**If our assertion service or OAuth endpoint goes down mid-conversation, is the session dead? We run self-hosted Claude Managed Agents behind a gateway.**

The session survives; only the turn ends. With the `oauth_exchange` credential supplier, the server gets short-lived gateway tokens by calling your HTTP callback and then your OAuth token endpoint. A failure at either one ends the current turn with a `session.error` event whose type is `model_request_failed_error`. The session itself remains usable afterward, so there is no need to create a replacement.

To learn why the call failed, look in the server log. Search for a line containing this text, which carries the reason:

```text
credential supplier failed
```